**Q: My file has headers like `wallet_address`, `third_party`, `type` and `hash`. What does TRES call those in its bulk transaction CSV?**

TRES Finance expects display names in the header row, and for these four columns the wording changes as well as the capitalization. The `tres-upload-tx-header-validation` skill in the TRES Finance plugin for Claude Code gives the replacements. Write `Organizational Wallet` instead of `wallet_address`, and `Participating Wallet` instead of `third_party`. The column you called `type` must be `Financial Action`, and `hash` must be `Transaction Hash`. Simply title-casing your existing keys would not produce these four names, so copy them verbatim, with exact spelling, spacing and title case. TRES rejects the snake_case versions.